Devon, a sourcer at a hospital network, notices that the same nurse appears twice in Greenhouse, once from a career fair and once from a referral. He also wants to leave a note about their phone call and check where she studied.

With the official Greenhouse MCP server connected, Claude can handle this candidate work from plain-language requests. Its Claude marketplace listing says that, for candidates and prospects, Claude can search and update candidates, track education and employment history, manage tags and attachments, add notes, merge duplicates, and work with prospect pools. Devon can ask Claude to find both records, merge the duplicates, show her education history, and add his note. The server's tools include `add_candidate_note` and `create_attachment`.